A team working in Claude may want to find risks, objections, next steps or stakeholder context in its revenue data, or may want to ask a question of that data or produce a brief from it. When the data sits in Gong AI OS, the Claude marketplace has a plugin whose listing describes exactly these uses. The listing says it "brings deep revenue insights into your Claude workflows." That plugin is called Gong.